Before recommending anything to her team, an operations lead at a small design studio wants to know how much of their shared to-do system an assistant could actually reach. Ticking off single items would not be enough, because the studio organizes work by client and discusses it in notes. The team uses Todoist, and the Todoist plugin in the Claude marketplace lists 24 tools, meaning named actions that the plugin makes available to Claude. They cover tasks, projects, sections, comments, activity, collaborators, assignments and workspaces. Examples from the list include `add-tasks`, `update-projects`, `find-sections`, `add-comments`, `find-activity`, `find-project-collaborators`, `manage-assignments` and `list-workspaces`. She can compare those eight areas of Todoist against the studio's habits and then add the plugin to Claude from its listing.